A dispatcher at a fire-sprinkler servicing firm needs to know whether a blank job list means a quiet day or a technical problem, because the two call for different responses.

Anthropic's Small Business plugin addresses this in its build-connector skill, which guides Claude in linking an owner's tools. To avoid silent failure, meaning a connector that stops working without saying so, the skill tells Claude to distinguish "no records" from "could not fetch" and to surface the second. Its example message concerns work orders pulled from ServiceTrade:

```
Work orders: unavailable — ServiceTrade returned an auth error. This is a
connector problem, not an empty queue.
```

The message marks the data as unavailable, gives the cause as an authentication error, and rules out the wrong reading. Returning an empty result instead would produce confidently wrong output that the owner believes.